# How to build a test fake for the Managed Agents Python client

A fake client lets unit tests run without calling Claude Managed Agents (beta). It is useful only if it exposes the methods that the real SDK has and rejects the rest, so this guide starts from an allowlist.

**1. Root everything at `beta`.** All Managed Agents resources are under `client.beta.*`. TypeScript shares the method names with Python, so the verb lists below also suit a TypeScript fake. A Go fake needs `client.Beta.*`, capitalized names, `New` for `create` and `Get` for `retrieve`.

**2. Write the allowlist.**

```python
FULL = {"create", "retrieve", "update", "list", "delete", "archive"}

METHODS = {
    "environments": FULL,
    "sessions": FULL,
    "vaults": FULL,
    "memory_stores": FULL,
    "memory_stores.memories": FULL - {"archive"},
    "memory_stores.memory_versions": {"list", "retrieve", "redact"},
}

def check(resource, method):
    if method not in METHODS[resource]:
        raise AttributeError(f"client.beta.{resource} has no {method}")
```

**3. Note which entries share a shape.** Environments, sessions, vaults and memory stores each have all six verbs, including both ways to retire an object: `delete` and `archive`. Go mirrors this with `New`, `Get`, `Update`, `List`, `Delete` and `Archive` on `Environments`, `Sessions`, `Vaults` and `MemoryStores`.

**4. Keep the three memory levels distinct.** The store has six methods. An individual memory inside it has five, because `archive` is missing. A memory version has three, and `redact` is the only one besides `list` and `retrieve`. The Go paths are `MemoryStores.Memories` and `MemoryStores.MemoryVersions`.

**5. Add negative tests.** Assert that `check("memory_stores.memories", "archive")` and `check("memory_stores.memory_versions", "delete")` both raise. Application code that assumes the store's verbs carry down to its children then fails in the test suite.